"Bump Opus 5.5 to Opus 5.6" looks like a one-line ticket for a tool that rewrites flat-pack furniture instructions. The current deployment is hosted on Azure, and the reviewer asks what else changes.

Two things change on Microsoft Foundry. First, Claude Opus 5.6 (`claude-opus-5-6`) is available only hosted on Anthropic, so it needs a deployment with that hosting option. Azure hosting and US Data Zone deployments call for a model hosted on Azure, such as Claude Opus 5.5 (`claude-opus-5-5`).

Second, Opus 5.6 is a Covered Model, a group that requires 30-day data retention unless you qualify to use them with zero data retention. Whether an organization qualifies is a question for its account team. Check the retention requirement before deploying. An Azure subscription with Legacy zero data retention should consult the guidance titled Legacy zero data retention on Foundry.